User and project subagent files in Claude Code can declare a permission mode of their own, which matters to an organization that removes auto mode by setting `disableAutoMode` to `"disable"`. The Claude Code HIPAA settings example README recommends pairing that change with a second setting that prevents such subagent files from loading. The setting to keep is `strictPluginOnlyCustomization`, which the example file `settings-hipaa.json` already includes.